Working over a terminal session with no browser at hand, a developer maintaining a grocery-substitution bot needs to see who is allowed to use the company's AWS key. The Claude Console has reported **Connection failed** for this customer-managed encryption key (CMEK), and the key policy is the suspect. One AWS CLI command prints it:

```bash
aws kms get-key-policy \
  --region <REGION> \
  --key-id <KEY_ARN> \
  --policy-name default
```

He fills in the key's region and its ARN, and leaves the policy name as `default`. In the output he looks for access granted to Anthropic's role and for an `org_uuid` condition holding the Anthropic organization ID without its `org_` prefix. The same command helps on Claude Platform on AWS, where the printed policy is compared with the one on the setup page after a failed attach.